**Worked example: from audit scope to experiment with Microsoft Clarity Skills - Automations.app**

Suppose a team wants more visitors to finish its sign-up page and has Microsoft Clarity data on how visitors behave there. Four skills from Microsoft Clarity Skills - Automations.app, a plugin in the Claude marketplace, fit this job. The order shown here is one possible arrangement chosen for the example, and each skill's role follows its description in the plugin's listing.

1. **Scope the work.** The team starts with `clarity-audit-brief`, which sets the scope of a Clarity website behavior audit, defines evidence and success metrics, and returns a focused plan for collecting evidence.

2. **Read the clicks.** With data in hand, the team turns to `clarity-click-heatmaps`. This skill interprets aggregate click heatmaps and element-level click distributions, and it does so without confusing clicks with users or conversions. A heavily clicked element on the sign-up page is therefore read as a quantity of clicks, not as a count of people or of completed sign-ups.

3. **Rank the ideas.** Next comes `clarity-cro-prioritization`, where CRO refers to conversion optimization. It takes aggregate behavioral clues from Clarity and turns them into a conversion optimization backlog ranked by evidence.

4. **Design a test.** For an item chosen from the backlog, the team uses `clarity-experiment-design`. Starting from Clarity aggregate observations, the skill designs a controlled UX experiment whose outcomes, sample assumptions and guardrails are stated explicitly.

After the four steps the team holds an evidence collection plan, an interpretation of click data, a ranked backlog and an experiment design.